**Q: Am I right that Anthropic's Zero Trust for AI Agents guide treats explainability as a must for regulated industries rather than a nice extra?**

You are. The guide says explainability "is not optional" for regulated industries handling financial, health, or personal data. Its term is decision explainability, which asks whether you can trace any agent action back to the input that triggered it and explain why the agent chose that response. The guide lists three things this ability enables: compliance demonstration, incident investigation, and customer trust. Both parts of the definition count, so a team has to be able to identify the triggering input and also account for the agent's choice.